**Getting a new connector's tools into a Claude Code session**

Once an MCP server is connected as a connector on claude.ai, its tools still have to be loaded in Claude Code. You can start a new session, or you can stay in the open one and use the command that reloads connectors along with plugins, which is `/reload-plugins`. Whichever route you take, verify the result by checking that the connector is listed here:

```text
/mcp
```